Two grant reviewers share an office. Marcus leans over and notices that Priya's Claude Desktop offers a model his copy doesn't list at all. He assumes something is broken on his laptop.

On Claude for Government, a different list is often expected. The model picker in Claude Desktop, the control that shows which Claude model answers and lets you change it, draws its entries from the seat tier your organization has assigned to you. If Priya and Marcus sit on different seat tiers, their pickers can show different models.

The useful first question is therefore whether they share a tier. If they do and Marcus is still missing a model, some models need a newer Claude Desktop version, and he should update the app or ask his IT administrator to update it.